A developer who launches Claude Code and sees it exit with text beginning `Claude Code didn't start because your organization sign-in has ended` will meet the same refusal on each attempt until they act. The three ways out are renewing the organization sign-in, moving to their own account, or signing out. Only the renewal is listed on computers where managed settings include `enforceAnthropicSignIn`, which requires the organization sign-in. The cause is the limited life, about a month at most, of a sign-in to an organization managed from the Enterprise Admin Console.